Releases 0.16.x and earlier of self-hosted Claude Managed Agents don't mount session volumes on Docker Compose. Rolling back to one of them has two effects on a session's `/workspace`: files from before the rollback are missing, and files created afterward last only until the sandbox stops. The session volumes themselves remain on disk, which means that you can still copy the earlier files out of them.